The triage rating in the cease-desist skill of Anthropic's claude-for-legal ip-legal plugin grades an incoming cease-and-desist claim on a four-level scale: substantial, debatable, weak or frivolous. It appears in the triage memo after the exposure assessment, in this template line:

```markdown
**Triage rating:** [substantial / debatable / weak / frivolous] — *structured read for routing, not a merit opinion; `[SME VERIFY]`*
```

The rating exists to help route the matter. It is not a merit opinion, and it is tagged for verification.